**`git branch --show-current` in the multi-line Claude Code status line example**

`git branch --show-current` supplies the branch name in the multi-line example for the status line, the bar at the bottom of Claude Code that shows a script's output. Outside a git repository the branch segment is left out. The Bash version tests for a repository first with `git rev-parse --git-dir > /dev/null 2>&1`. The Python and Node.js versions wrap the git call in try/except or try/catch and suppress stderr.

```bash
BRANCH=""
git rev-parse --git-dir > /dev/null 2>&1 && BRANCH=" | 🌿 $(git branch --show-current 2>/dev/null)"
```